Omar runs language drills online and wants his server program to play prepared pronunciation clips to students during a call, as though someone were speaking into a microphone.

The Zoom Video SDK for Linux injects audio through a virtual microphone: a class implementing `IZoomVideoSDKVirtualAudioMic`. The Zoom plugin's Linux guide in anthropics/knowledge-work-plugins shows it:

```cpp
class MyAudioMic : public IZoomVideoSDKVirtualAudioMic {
public:
    virtual void onMicInitialize(IZoomVideoSDKAudioSender* sender) override {
        audio_sender_ = sender;
    }
    virtual void onMicStartSend() override {
        // Start sending audio frames
    }
    virtual void onMicStopSend() override {}
    virtual void onMicUninitialized() override { audio_sender_ = nullptr; }

    void SendAudio(char* data, unsigned int len, int sampleRate) {
        if (audio_sender_) {
            audio_sender_->Send(data, len, sampleRate);
        }
    }
private:
    IZoomVideoSDKAudioSender* audio_sender_ = nullptr;
};
```

`onMicInitialize` stores the sender, the object that carries audio into the session, and `onMicUninitialized` resets it to `nullptr`. `SendAudio` calls `Send` only when the sender is non-null, which skips sending before initialization and after uninitialization.